Search indexing in a Claude Enterprise organization with a customer-managed encryption key (CMEK) depends on timing. Once your key has taken effect, which happens up to a day after you add it, chats and project files that are added or updated get indexed under your key. Content that was indexed earlier stays under Anthropic's key until it is updated or deleted.